**Odd edge case, but what if a tool argument is ordinary ASCII and just happens to look like the MCP Base64 wrapper already? Can my client pass it straight through?**

It can't. MCP Streamable HTTP (protocol version 2026-07-28) marks Base64-encoded header values with a sentinel pattern: they start with `=?base64?` and end with `?=`. A literal value of that shape would be ambiguous, because a server couldn't tell it apart from encoded data. Clients therefore MUST Base64-encode any plain-ASCII value that matches the pattern, even though all its characters are legal in a header.

For example, the string `"=?base64?literal?="` mirrored into an `Mcp-Param-{Name}` header is sent like this:

```text
Mcp-Param-Val: =?base64?PT9iYXNlNjQ/bGl0ZXJhbD89?=
```

Decoding once on the server gives back the original string.